# Worked example: time limits and replay in Workload Identity Federation

Workload Identity Federation (WIF) accepts a JWT from your identity provider, sent as the `assertion` to `POST /v1/oauth/token`, and returns a short-lived Anthropic access token. Consider five assertions sent to an issuer with default settings. Each has a valid signature, includes the required `sub`, `iat` and `exp` claims, and stays within the 16 KiB size cap.

| Case | Details | Outcome of the check |
| --- | --- | --- |
| A | Issued 5 minutes ago with a 10-minute lifetime | Passes |
| B | `iat` is 20 seconds ahead of Anthropic's clock | Passes within the leeway |
| C | `exp` passed 45 seconds ago | Rejected |
| D | Issued just now, `exp` is 2 hours after `iat` | Rejected |
| E | Same `jti` as an assertion already exchanged | Rejected |

Cases B and C turn on clock skew. The rule is that `iat` is not in the future and `exp` is, with 30 seconds of leeway on `exp`, `nbf` and `iat`. Twenty seconds falls inside that window and 45 does not.

Case D is unexpired but lives too long. `exp` minus `iat` is 7,200 seconds, above the issuer's default maximum of 1 hour. That maximum is adjustable for each issuer in the Claude Console.

Case E is a replay. While the issuer's `check_jti` field is enabled, as it is by default, an assertion with a `jti` claim can be exchanged only once for each issuer. An assertion that has no `jti` is outside this check.

The `token_lifetime_seconds` field also defaults to one hour (`3600`), but it has its own limits. It accepts integers from `60` through `86400`, so `30` or `90000` is rejected at request time.